**/actvox-inbox just lists what's waiting and doesn't touch any of it, correct?**

Correct. The /actvox-inbox command in the ActVox plugin for Claude lists the ActVox tasks and @mentions that wait for the agent. Its description in the Claude marketplace adds that it "Leaves every task and mention as it is." Running it shows you the pending items without taking or altering any of them. When you want one of those items worked on, the plugin has a separate piece, actvox-worker, which handles one assignment or @mention and is meant to be used only after you have picked a specific item.